**Why is my API key echoed into the bootstrap command?**

*Someone on my team pasted me this for our self-hosted Claude Managed Agents server. I'd like to understand each part before I run it.*

```bash
echo "$ANTHROPIC_API_KEY" | ./cma-server-admin bootstrap \
  -base-url http://127.0.0.1:8400 -name my-env -key-file -
```

The command creates an environment and an environment key for workers that you run yourself. Its parts are:

- **`-key-file -`** goes with the pipe: `echo` feeds in your server API key, which `ANTHROPIC_API_KEY` holds in place of a Claude API key.
- **`-name`** names the new environment, here `my-env`.
- **`-base-url`** is the address where your workers reach the server.

`cma-server-admin`, the admin CLI, calls the server at that `-base-url` address as well. Run the command on a machine that can reach whatever address you pass.